**Q: If I only need a brief nudge from the advisor model each time, where do I set a length limit? On the request itself?**

Set it on the advisor tool's definition in the `tools` array of your Claude API request:

```
tools[].max_tokens
```

The advisor tool gained this `max_tokens` parameter on June 2, 2026. It caps the advisor model's output for each call, so the limit applies every time the advisor is consulted. Shorter advisor responses reduce both latency and output token cost. The parameter suits workloads that don't need full-length advisor responses, which describes your brief-nudge case.